**Enforcing limits takes guardrails**

A developer might tell Claude in a system prompt to stay on one task and assume that customers are now restricted. Claude Platform doesn't accept that by itself as a limit on what customers can ask or receive. The restriction has to be enforced by guardrails in the product, and only then can the offering be classified as non-promptable, the class for offerings with reliably limited instructions or output.